Keeping agent and environment definitions in version-controlled files is the recommended practice for Claude Managed Agents (beta). Under this approach, the application code does not build those objects; the files describe them, and a sync step applies the files. The command that performs the sync is `ant apply`. A Rust project that would otherwise assemble `AgentCreateParams` and `EnvironmentCreateParams` in its own source should prefer this file-based route.